**The burden of proof when excluding a Claude model tier**

A court presumes innocence because the two possible mistakes are unequal. The cost-plausibility screen in an eval-driven Claude cost search works on a similar presumption. The search tests cells of a grid, with model tiers as rows and effort levels as columns, and the screen decides which tiers get a row. A tier is presumed to belong, and doubt is resolved by keeping it.

The case for removal has two parts, and both must be made. First, no cost projection inside the documented error band may place the tier's low-effort cell below the medium-effort cell of the next tier down. Second, there may be no measured or reported evidence that the tier's token economy closes that gap for this kind of workload. Only then does the tier move to the extension above the grid.

Token-economy evidence needs careful handling. Smarter tiers do spend fewer tokens per task, but the amount varies with the workload regime and with the pair of models compared, and the economies measured so far are single-draw readings. They indicate which way the effect runs and say little about its size.

The presumption follows from what each mistake costs. A tier admitted in error is first probed at low effort, its cheapest cell, and a fail there prunes an entire column. A tier excluded in error produces no visible symptom. The only mechanism that can recover it is the extension trigger, which fires when the top row's low cell fails and that row's passing cells price near the extension tier.

Whatever the screen concludes goes into the pre-registration, the plan fixed before round 1, together with the basis for the verdict.